**My understanding is that Vercel Connect issues tokens based on what the individual user is allowed to do. Is that correct?**

That matches how Vercel describes it on the Claude Marketplace. Vercel Connect mints tokens for your app, and the listing gives them three properties: they are short-lived, they are scoped, and they map back to a user's permissions. The purpose, in the listing's words, is "so a user never accesses systems and data they shouldn't." That outcome is Vercel's own claim. Connect is one of two features that the listing offers for governing and securing apps created with Claude. The other is Vercel Passport, which gates apps behind your identity provider.